**What happens if I pick the Anthropic managed card, and why can't I select it?**

*I want our workspace off our bucket but still on Enterprise Frontier Safeguards. I figured "Anthropic managed" does that, though the Console won't let me choose it.*

That card doesn't keep you on Enterprise Frontier Safeguards (EFS, in beta). On a workspace's Data retention page in the Claude Console, both **Anthropic managed** and **Legacy ZDR** (Zero Data Retention) remove the workspace from EFS. Choosing **Anthropic managed** has another possible effect: it can switch Anthropic Human Review on again.

When the card can't be selected, change your organization's policy for new workspaces first, then return to the page. The other way off the bucket is selecting another one under **Sealed Safety Data storage**, which calls for a conversation with your Anthropic account team beforehand.